**Reconstructing which model ran on v2.1.332**

Ingrid, a QA lead at a mapping company, is comparing old test runs in which her scripts selected models in Claude Code by alias, the short name that stands for a model version. Her notes record Claude Code v2.1.332 and the provider for each run but not the model.

The alias changes in that release give her the answer. In v2.1.332:

* `sonnet` changed to resolve to Sonnet 5.5 on Google Cloud's Agent Platform and on Microsoft Foundry.
* `sonnet` changed to resolve to Sonnet 5 on Mantle alone.
* On Foundry, `opus` resolved to Opus 5.5 and `default` resolved to Sonnet 5.5.

These mappings later moved again: v2.1.354 changed `opus` to Opus 5.6 and `sonnet` to Sonnet 5.6. For future runs, Ingrid records the model that `/status` shows alongside the version.